A developer who built an internal code review bot for a retail chain is told to get the company approved for Anthropic's safeguards program, and she plans to fill in the form alone one afternoon. Most answers in the Enterprise Frontier Safeguards (EFS, in beta) application come from other teams, so she should ask them early.

She personally needs a government ID and a selfie, if she hasn't yet verified her identity in the Verification Portal, Anthropic's site for applying to programs.

Legal supplies the company's legal name and addresses, its registration country, number, and date, and the majority owner with any record of ownership.

Finance supplies at least one publicly available figure with its source. The figure can be revenue, valuation, funding raised, or number of employees, and one of these four is enough.